**When a block you sent never reaches the model**

Suppose you pass an earlier turn back to the beta Messages API and it contains a `thinking`, `redacted_thinking` or `connector_text` block. If that block fails a binding check, for example because it was created by a model whose reasoning the requested model may not read, the API can strip it out of the prompt instead of showing it. With the `thinking-binding-controls-2026-08-01` beta header set, each such removal appears in the response's `input_transformations` array as an entry whose type is `thinking_dropped`.

```json
{"type": "thinking_dropped", "path": "messages.5.content.0", "reason": "model_binding_mismatch"}
```